**How does an MCP tool call block say which server the tool belongs to?**

*I'm including an MCP tool call in my messages on the beta Messages API. I have the call's ID, the tool name and the input. Is that enough?*

One required field is still missing: `server_name`, a string holding the name of the MCP (Model Context Protocol) server. In the beta Messages API, an `mcp_tool_use` input block requires `id`, `input`, `name` and `server_name` alongside its `type`. The `input` value is a map, while the other three are strings. `cache_control` is the only optional field on the block.

```json
{
  "type": "mcp_tool_use",
  "id": "YOUR_TOOL_USE_ID",
  "name": "list_issues",
  "server_name": "issue-tracker",
  "input": {"state": "open"}
}
```

The tool name, server name and input here are example values.